From 2 to 64 teams or players, in any sport: that is the stated range for a Claude plugin component meant for people running a tournament, cup, playoff or game night. Such an organizer might want a plan of who plays whom, a knockout or elimination draw, or the bracket itself. The component described for those requests is tournament-bracket-maker, included in the Tournament Bracket Maker plugin listed on claude.com.